`axt-verify` runs as one open-source Go binary on your infrastructure, and it keeps its trust anchors independent of the API whose answers it checks. For Anthropic's Access Transparency transparency log (beta), the signing keys it trusts are built into each release. The origin, the log's identifying first line on every signed checkpoint, is derived from the organization UUID you copy from the Claude Console and pass with `--org`; a checkpoint with any other origin line is rejected. After Anthropic rotates a key, move to the release carrying the new key on the switch date.